Blaze SQL is a plugin in the Claude marketplace for querying databases and data warehouses from Claude. The summary line of its listing says that those queries come "with shared context, governance, observability." The same line adds a statement about where the plugin can be used: "Works in Claude dashboards." Both statements are claims made by the Blaze SQL listing itself.